`ant messages create <<'YAML'` makes the `ant` CLI take a Claude Messages API request body written in YAML. The body sets `model`, `max_tokens` and a `messages` list whose entries each have `role` and `content`:

```bash
ant messages create <<'YAML'
model: claude-opus-5-6
max_tokens: 1024
messages:
  - role: user
    content: Hello, Claude
  - role: assistant
    content: Hello!
  - role: user
    content: Can you describe LLMs to me?
YAML
```

This request sends three turns to Claude Opus 5.6. Repeating the `--message` flag once per message, in order, is the alternative.